**I asked Claude to pull together everything about our product launch from email, Teams, and SharePoint, and it gave me maybe half of what I expected. How do I get fuller results?**

Partial results from Claude's Microsoft 365 connector call for a sharper request. Four adjustments can help:

* Be more specific about what you need.
* Specify locations and date ranges.
* Use exact phrases from the content.
* Break a complex request into simpler questions.

For your launch, ask about March's Outlook threads first, quoting a phrase you remember from them. Then ask separately about the Teams discussion and the SharePoint documents. Teams and SharePoint requests need a work or school account.